Named profiles are the Anthropic CLI's way to handle more than one Claude Platform workspace. A profile is a saved login, and because an interactive-login token is bound to at most one workspace, each workspace gets a profile of its own. `ant auth login --profile <name>` logs a profile in and creates it when no profile by that name exists yet. The profile names below are examples:

```sh
ant auth login --profile research
ant auth login --profile support
```